**Where an untagged message always gets a reply**

If a person wants every message answered without ever typing `@Claude`, the place to write is a one-to-one DM with Claude Tag. Since only that person and Claude are in the conversation, anything sent is meant for Claude, and it responds each time. The guarantee applies to one-to-one DMs specifically: a top-level message in a group DM that includes Claude is answered without a mention only some of the time.